**Q: I'm fairly new to this. Why would the amount of text a model can read at once matter for Mintlify's docs assistant?**

That amount is called the context window, and Anthropic's Mintlify case study says the extended 200k context window in Claude Opus 4.5 proved essential. The reason is size: documentation sites often span hundreds of pages covering APIs, SDKs, tutorials and reference material. The alternative is chunking, meaning splitting the content into pieces, which loses context. With Opus 4.5, Mintlify could process entire documentation codebases in a single request, and the case study says this let its AI assistant give more accurate, contextually relevant answers.